# Devtools for the Claude Office add-in: macOS and Windows compared

Because the Claude Office add-in lives in an embedded WebView without its own F12 key, an admin who needs its JavaScript errors or network tab attaches the operating system's browser devtools. The debug command of Anthropic's `claude-for-msft-365-install` plugin gives a separate recipe per platform, and the amount of preparation differs sharply.

| | macOS | Windows with WebView2 (Chromium) |
|---|---|---|
| Tool | Safari Web Inspector | Edge DevTools |
| Preparation | Three gates | None |
| Right-click item in the task pane | **Inspect Element** | **Inspect** |

On a Mac, the three gates are Office developer extras, the Safari Develop menu, and the macOS Developer Tools allowlist. The second of these lives in Safari itself: under Settings → Advanced, the box *Show features for web developers* must be checked. The plugin singles out the third gate, the allowlist, as the step everyone misses.

Windows has a different complication: the recipe depends on which WebView engine Office is running. Current Microsoft 365 on Windows 10 or 11 with the WebView2 runtime uses Chromium, and this is the common case. Older perpetual Office, or a machine lacking the runtime, may still run IE11/Trident, which needs another procedure.

For the Chromium case, a right-click inside the task pane followed by **Inspect** is all it takes. When that menu item is absent, the fallback is **Microsoft Edge DevTools Preview** from the Microsoft Store. That app lists every attachable WebView2 target, Office add-ins included, so the admin launches it, locates the add-in's URL in the target list, and clicks to attach.